**If I archive an agent in Claude Managed Agents, do my running sessions die? I was planning to archive it over the weekend and restore it Monday.**

Existing sessions continue, but the Monday restore isn't possible. In Claude Managed Agents (beta), `POST /v1/agents/{agent_id}/archive` (ArchiveAgent) moves the agent, a saved configuration, into its terminal state. No unarchive operation exists.

Archiving has three effects. The agent becomes read-only. Sessions already created from it carry on. New sessions can no longer reference it.

For a temporary break, leave the agent unarchived and stop creating sessions against it from your own code. Call the archive endpoint, or `client.beta.agents.archive` in the Python and TypeScript SDKs, only when you never intend to start another session with that agent.